Tomás covers a busy sector and his calendar shifts constantly. He signs up for his research provider's sessions, forgets which ones he joined, sometimes has to drop out, and wants to see what is coming and what has moved. He asks which parts of the provider's Claude add-on deal with this.

In the BWG Global Research plugin, five of the nine tools concern events and scheduling. The event tools are `bwg_register_event`, `bwg_cancel_event_registration` and `bwg_my_registered_events`. The schedule tools are `bwg_forward_schedule` and `bwg_forward_schedule_changes`. These line up with two things BWG says the plugin offers: access to its upcoming research schedule, and getting added to upcoming forums. BWG ties that access to subscription entitlements, so what Tomás can join depends on his subscription.